A prompt caching read on Claude Platform is priced as a percentage of the model's base input price, and that percentage varies by model. It is 2.5% on Claude Fable 5.2, Claude Mythos 5.2, Claude Fable 5.1 and Claude Mythos 5.1. It is 5% on Claude Opus 5.6, Claude Opus 5.5, Claude Sonnet 5.6 and Claude Sonnet 5.5. Other models use 10%, among them Claude Fable 5, where a cache read costs $1 per million tokens against a $10 input price.